**Starting a Ruby Model Context Protocol server from an empty folder**

Getting from nothing to a Ruby project ready for MCP server code takes four steps: make and enter a directory, generate a Gemfile, pull in the SDK dependency, and create the file that will hold the server. In Windows PowerShell that looks like this:

```powershell
mkdir weather
cd weather
bundle init
bundle add mcp
new-item weather.rb
```

macOS and Linux users type `touch weather.rb` for the final line instead. The command that brings in the Ruby MCP SDK on every platform is `bundle add mcp`.